**Q: I attach new instructions to a tool result, worded like "given the output you just saw, do X". Is it safe to assume the agent has seen that output?**

That assumption isn't safe. In a Claude Managed Agents session with async tools (beta, header `managed-agents-2026-04-01`), a `system.message` that you send along with a call's result can take effect before the agent reads the output of the script. Sending the two together doesn't guarantee that the output comes first.

Write the `system.message` so that it makes sense in either order. An instruction that refers to "the output you just saw" may be in force at a moment when the agent hasn't yet read that output.